An accountant handoff can take two forms with Claude's Small Business plugin (Pro, Max, Ultra, Team or Enterprise plan). If the need is quarterly estimated tax figures or a year-end list of 1099s in an accountant-ready format, the skill to use is tax-season-organizer. If the need is to compare the books with payment processor records, see the discrepancies flagged, and get a written close packet, the skill to use is month-end-prep.